Priya runs a small bakery and has Claude reorder flour and boxes from the same supplier site every few weeks. Each time the task reached the sign-in screen, she had to stop shaping dough and type her details again. She wondered whether the sign-in could be remembered.

The Claude changelog entry of Dec 18, 2026 announced saved logins for Claude's browser tasks, which covers her case. A browser task is work Claude does on a website through its cloud browser. The feature, labeled beta and listed for individual accounts, lets a user save a login once. On later visits, Claude's cloud browser can sign in to that site for the user. Priya would save the supplier login during one order by selecting Save for next time, and on the next reorder the browser could enter the password for her.